**403 errors on Claude Models on Google Cloud (Anthropic managed)**

On Claude Models on Google Cloud (Anthropic managed), each request is checked by Google Cloud before it is forwarded to Anthropic. To fix a 403 there:

* Confirm that `claude.googleapis.com` is enabled on your project.
* Confirm that the caller's IAM role allows the request.
* If the error reads `Permission 'UNKNOWN' denied`, inspect the request's path. That message means Google Cloud doesn't offer the route, so no IAM role can fix it.